**Q: My HTTP helper puts an older `anthropic-version` value and a JSON content type on everything. What should it send to the Claude Enterprise Plugins API?**

A Plugins API request made without the SDK or the `ant` CLI carries two headers, `x-api-key` and `anthropic-version: 2026-10-21`. The first holds your Enterprise Admin API key. A list call looks like this:

```
GET /v1/organizations/plugins
x-api-key: <your Enterprise Admin API key>
anthropic-version: 2026-10-21
```

Add `content-type: application/json` when the request has a JSON body. Update the helper so that it sends the version value above and attaches the content type to JSON-body requests. If you move to the SDK or the CLI later, they send the `anthropic-version` header for you.